A skincare founder has a photo of her spokesperson with hands at her sides, but the second clip of the ad must show those hands holding the jar up. The QuickDesign skill covers this in its decision tree for multi-segment videos. If the state change is significant and the source reference image contradicts it, the skill says to generate a state-matched reference image for that segment with the image model nano-banana-2. Each edit costs about 24 credits at 2K.

Skipping the edit has a stated consequence: the action description loses to the reference image, and the state break is visible at the cut. The skill's other examples are glasses off when the source has them on, and an empty mouth when the source shows a crystal in it. The founder's second segment therefore gets its own reference, showing the jar in hand.